To warn about `rm -rf` in general, a rule should not name a particular directory. The pattern `rm -rf /tmp` matches only that exact path, so the same command aimed elsewhere would go undetected. A pattern without the path covers the command itself and tolerates extra spacing:

```yaml
pattern: rm\s+-rf
```

Pinning a pattern this tightly is the "too specific" pitfall, one of the common mistakes that the writing-hookify-rules skill names for rules in the hookify plugin (anthropics/claude-plugins-official).